**How to judge re-predicted binder complexes with binder-gauntlet**

These steps follow the binder-gauntlet skill in Anthropic's anthropics/life-sciences repository. They apply when designed protein binders are re-predicted in complex with their target.

1. **Write the consensus rule first.** Check A4 requires the rule to be stated before anyone looks at results and then applied uniformly. The skill's example is that every independent predictor you ran, with at least one held back from selection, reproduces the designed pose at DockQ ≥ 0.49 and gives interface confidence in the range of the positive controls. DockQ measures agreement between the predicted complex and the designed pose.

2. **Gather positive controls.** Check A3 uses a natural partner or known binder extracted from a deposited complex, if one exists, along with an engineered high-affinity variant if one is public.

3. **Gather negative controls.** There are three kinds: composition-preserving scrambles of several designs, a well-folded unrelated protein of similar size, and a decoy target, which is an unrelated protein of the same fold class as the real target.

4. **Run the controls through the identical protocol.** Report the score distributions and where each design falls. Any design that scores with the negatives fails A3.

5. **Apply the literature pass marks.** DockQ ≥ 0.49 is "medium" and DockQ ≥ 0.23 is "acceptable". Binder Cα RMSD to the design should be ≲ 2 Å. Interface pAE, an interface confidence measure, should be < 10.

6. **Limit the pAE line to its calibration.** The mark of 10 is calibrated for AF2 initial-guess. For other predictors, report the value beside the controls' values and do not treat 10 as a pass line.

7. **Record lost independence.** Once the consensus check has been used for selection, it is no longer an independent check.